Someone has to run the experience a person sees and keep several server connections organized at once. The Model Context Protocol (MCP) splits this work in two. Making the server connections possible falls to MCP clients, which operate at the protocol level. Managing the overall user experience and coordinating those clients falls to the application the person actually uses, such as an IDE or Claude.ai, and MCP calls that application the host.